**Q: Azure AI Foundry sign-in from Claude Desktop has to pass a Conditional Access policy that requires a compliant device. Is there a setting for that? Some of our machines run Linux.**

There is a setting for third-party (3P) deployments, but it will not cover the Linux machines. Claude Desktop v1.24012.0 (2026-07-21) added a `broker` option to the `inferenceFoundryAuthFlow` key. With `broker`, sign-in to Azure AI Foundry goes through the operating system's native account broker on Windows or through Company Portal on macOS. That route lets sign-in satisfy Conditional Access policies that require a compliant device. The option works on Windows and macOS only.